Safety Cases, summaries, and Safety Notices reach your Amazon S3 bucket through one IAM role in Enterprise Frontier Safeguards (beta) customer-owned storage. They are written under `review-cases/`, `review-summaries/`, and `review-notices/` respectively, and the role can permanently delete all three kinds. It also reads and lists the cases, and does the same for responses that your team keeps under `review-responses/`. Two limits apply: Transcripts are unreadable to it, and a response can't be written, changed, or deleted through it. Holding `kms:GenerateDataKey` and `kms:Decrypt` on the bucket's key, this role ends in `review`.